**Long book-chapter drafts through the Message Batches API**

*Our publishing tool drafts whole chapters, and we send the jobs through Claude's Message Batches API because it's asynchronous and half price. Is there any way to let one batched request produce a really large response, on whichever model we pick?*

There is a way, though not for every model. Enabling the beta `output-300k-2026-03-24` on the batch lifts the `max_tokens` cap to 300,000 for its requests. That higher cap applies to supported models only, and two are excluded: Claude Opus 5.6 and Claude Sonnet 5.6. If your chapter jobs currently target either of those, the beta won't give them the 300,000 ceiling, so the model choice has to be settled before you plan around that number.